**The per-turn `messages.create` call in the tool search recipe**

`claude_client.messages.create` is the Python SDK call that the Claude Cookbook recipe "Tool search with embeddings" (November 24, 2025) makes once per turn. It passes five arguments: the model, an output limit of 1024 tokens, the tool list, the message history, and a beta header.

```python
MODEL = "claude-sonnet-5-5"
claude_client = anthropic.Anthropic()

response = claude_client.messages.create(
    model=MODEL,
    max_tokens=1024,
    tools=TOOL_LIBRARY + [TOOL_SEARCH_DEFINITION],
    messages=messages,
    extra_headers={"anthropic-beta": "advanced-tool-use-2025-11-20"},
)
```

`TOOL_LIBRARY` holds the weather and finance tools, and `TOOL_SEARCH_DEFINITION` describes `tool_search`, the tool Claude uses to find them.